Who wins when two answers arrive for the same paused tool call in Claude Managed Agents (beta)? For the reference custom tool loop, the restart-safe TypeScript client, the sender's identity doesn't matter, only which answer is processed first. If that answer allows the call, any prompt still waiting on a person is closed. The deciding event is `user.tool_confirmation`. Because anyone's counts, scripts must be kept from API keys, Claude API access tokens and self-hosted workers' cloud credentials, or they can approve their own calls.